After getting DeepSearchQA running, a two-person evaluation team blocked out a week to rebuild their agent for BrowseComp. They assumed that a second benchmark meant a second harness.

With the Claude Cookbook's agentic search harness (Python SDK, Messages API, `claude-sonnet-5-5`), the only harness change is the grader. The difference between the benchmarks is the shape of the answer. DeepSearchQA is scored with F1 against a set of expected items, while a BrowseComp question has a single answer, as in "Which 1995 film…". The team loads the BrowseComp questions and replaces `grade_response` with `grade_browsecomp`, both imported from the notebook's `utils.agentic_search` module.

The tools, the betas and `sample()`, the function that runs the agent loop on one question, all stay unchanged. For a strict reproduction of the published score, they also check the model card for the exact effort tier and compaction trigger used for BrowseComp.